**New spans after upgrading the Anthropic Ruby SDK**

When spans from the Anthropic Ruby SDK start appearing among an app's exported traces after an upgrade, and outgoing requests carry trace context headers from the global propagator, the cause is native OpenTelemetry tracing. It arrived on 2026-10-14 in version 1.79.0, and the SDK creates the spans whenever the app has registered a global tracer provider. Two switches turn it off. One is set in the environment:

```
ANTHROPIC_OPEN_TELEMETRY=false
```

The other is an argument given to the Ruby client:

```ruby
open_telemetry: false
```